**Q: How does a `/privilege-log-review` run end?**

It ends with a decision tree of next steps. The privilege-log-review skill in Anthropic's claude-for-legal litigation-legal plugin tells Claude to close with the next-steps decision tree defined in the `## Outputs` section of CLAUDE.md; the plugin's configuration file lives at `~/.claude/plugins/config/claude-for-legal/litigation-legal/CLAUDE.md`. Claude is to customize the options to what the skill just produced, so the branches reflect that particular review of the privilege log. The choice among them is not Claude's to make. As the skill puts it, "The tree is the output; the lawyer picks."